**Reconnecting services after moving to Claude Science in Claude**

A cloud storage link or connector login that worked in the Claude Science app will be missing after your projects move to Claude. Reconnecting is a manual step and is possible where Claude supports that connection. A Team or Enterprise member who needs a custom connector generally waits for an Owner to add it first, then signs in with their own account. Connector sign-ins, custom connectors and cloud storage connections all belong to the group that doesn't come over automatically.